**Code review: reasoning and spending settings in a Python Claude Agent SDK project**

A pull request upgrades a service to version 0.1.36 of the Python Claude Agent SDK and leaves its options untouched. `ClaudeAgentOptions` is the object that configures an SDK session.

```python
options = ClaudeAgentOptions(
    max_thinking_tokens=8000,
    max_budget_usd=5,
)
```

**Comment 1: `max_thinking_tokens` is deprecated.** This option arrived in version 0.1.6 as a ceiling on the tokens allocated to Claude's internal reasoning, so that developers could trade response quality against token usage. Version 0.1.36 deprecated it and added a `thinking` field to `ClaudeAgentOptions` for fine-grained control over extended thinking. That release supplied three `ThinkingConfig` types for the field: `ThinkingConfigAdaptive`, `ThinkingConfigEnabled` and `ThinkingConfigDisabled`. Please move to `thinking`. If a teammate adds `thinking` later while the old line remains, `thinking` takes precedence, and the leftover 8000 will mislead readers.

**Comment 2: consider `effort`.** The same 0.1.36 release added an `effort` field for controlling thinking depth. It supported four values: `"low"`, `"medium"`, `"high"` and `"max"`. If the aim of the old cap was to set how deeply Claude thinks, this field expresses that aim directly:

```python
options = ClaudeAgentOptions(
    effort="medium",
    max_budget_usd=5,
)
```

**Comment 3: keep `max_budget_usd`.** Like `max_thinking_tokens`, it dates from version 0.1.6, but it limits money rather than reasoning tokens. It sets a maximum spend in USD for the SDK session, and the session terminates automatically once that budget is exceeded, which helps prevent unexpected costs. The calling code should therefore expect that a session can end before its task is finished.